**Asked by a developer with a wrong assumption:** If Managed Agents sends me a custom tool call, the permission check already passed, right?

**Answer:** No. In Claude Managed Agents (beta), your client reads `evaluated_permission` on the `agent.custom_tool_use` event and runs only allowed calls. `allow` means run it. `ask` means get a decision and send it first. Any other value means don't run it. In Python:

```python
match event.evaluated_permission:
    case "allow":
        allowed = True
    case "ask":
        allowed = approved_by_user(event.name, event.input)
        client.beta.sessions.events.send(
            session_id,
            events=[
                {
                    "type": "user.tool_confirmation",
                    "tool_use_id": event.id,
                    "result": "allow" if allowed else "deny",
                },
            ],
        )
    case _:
        allowed = False
```

`approved_by_user` is your own function. Run the tool and send `user.custom_tool_result` only when `allowed` is true. A denied call gets the confirmation, and the tool is never run.